On-demand compaction (Claude API beta `compact-2026-09-04`) can return a 200 with no `compaction` block, meaning no summary was written. The application then has a choice. It can resend the request with more room or with fewer messages, following what `stop_reason` suggests: `max_tokens` signals a cut-off summary, and `model_context_window_exceeded` signals no room for the summarization prompt. It can also continue the conversation without a summary.